**Q: My call with Claude's xlsx skill came back fine. What code gets the workbook from that response onto my disk?**

The Excel example in the Claude Skills Cookbook does it in three moves. It loops over `response.content` until it finds a `tool_result` block whose output mentions a `file_id`, passes that ID to `client.files.download`, and writes `file_content.read()` to a local file opened in `"wb"` mode:

```python
file_id = None
for block in response.content:
    if block.type == "tool_result" and hasattr(block, 'output'):
        if 'file_id' in str(block.output):
            file_id = extract_file_id(block.output)  # Parse the file_id
            break

if file_id:
    file_content = client.files.download(file_id=file_id)

    with open("outputs/budget.xlsx", "wb") as f:
        f.write(file_content.read())
```

Here `extract_file_id` is the function that parses the ID out of the tool output; the example calls it without showing its definition.